Luis teaches history at a school that provides staff with an AI assistant other than Claude. He wants to take Claude Academy's course on teaching AI Fluency but hesitates, because the first exercise tells him to start a conversation with Claude.

He can take the course with the tool he has. The course refers to Claude in many examples for convenience only, and nothing in it requires a specific language model or a particular company's product. An educator can work with a preferred AI assistant, or with a combination of several different models or products. For the Lesson 1 exercise "Mapping Your Teaching Context", Luis opens a conversation in his school's assistant, shares the lesson's fluency summary and video transcripts, and follows the same steps. He could also split his work between that assistant and Claude.